An online auction house reviews code in two passes: the first gathers possible bugs, and the second verifies each candidate and ranks the survivors. The first-pass prompt never mentions the second pass and still says "don't nitpick," so its lists arrive short.

On Claude Sonnet 5, such an instruction might be followed faithfully, with identified bugs dropped as below the bar before verification ever sees them. When a harness has a separate stage for verification, deduplication, or ranking, the finding-stage prompt should state explicitly that the model's job there is coverage and not filtering. The recommended language includes these lines:

```text
Do not filter for importance or confidence at this stage - a separate verification step will do that. Your goal here is coverage: it is better to surface a finding that later gets filtered out than to silently drop a real bug.
```

The auction house should remove "don't nitpick" from pass one, add those lines, and leave the filtering to pass two.